**What an MCP server gets to see**

When a host application uses both a database server and a files server over the Model Context Protocol (MCP), each is given only the context it needs. The complete conversation history is kept by the host, which also governs any interaction between the two servers and enforces security boundaries. This follows from a design principle in specification version `2026-07-28`: an MCP server should be unable to read the entire conversation or to "see into" another server.